# PR Validation and Nightly Drift Detection Compared

The `validate-plugins` action in anthropics/claude-plugins-community checks Claude plugin marketplace repositories, and its README shows two ways of running it.

| | PR validation | Nightly drift detection |
|---|---|---|
| Trigger | `pull_request` | `schedule` and `workflow_dispatch` |
| Steps 11 and 20 (invariants, canonical schema) | full marketplace file | full marketplace file |
| Step 30 (external plugins) | changed entries only | all external entries |
| Steps 40 and 41 (in-repo folders) | changed folders only | disabled |

## What differs

Steps 30, 40 and 41 are diff-gated so that PR CI stays fast, while steps 11 and 20 always read the whole file. The nightly run widens step 30 with `validate-all-external`, which catches external repos that were deleted or force-pushed past their pinned SHA. It also sets `skip-local-folders`, the input that disables steps 40 and 41:

```yaml
on:
  schedule:
    - cron: '23 7 * * *'
  workflow_dispatch:

jobs:
  drift:
    runs-on: ubuntu-latest
    permissions:
      contents: read
    steps:
      - uses: actions/checkout@v4
        with:
          fetch-depth: 0
      - uses: anthropics/claude-plugins-community/.github/actions/validate-plugins@<PINNED-SHA>
        with:
          validate-all-external: "true"
          skip-local-folders: "true"
```

A companion input, `skip-external`, disables step 30. Both skip inputs default to `false`.

## What stays the same

Each workflow checks out with `actions/checkout@v4` and `fetch-depth: 0`, holds `contents: read` permission, and references the action by commit SHA, never `@main`. The PR example passes `marketplace-path: .claude-plugin/marketplace.json` explicitly. The nightly example omits the input, and its default is that same path.